**Q: Why does Claude for Manufacturing ask us for downtime cost per hour instead of working it out itself?**

The plugin's `onboarding` skill tells Claude to ask for downtime cost per hour explicitly and never to compute it during setup. The skill names the consequence of lacking the figure: without it, the morning report prices scrap only, "permanently, and quietly." Downtime cost per hour is one of the commercial rates captured in Step 10, alongside labor rate, burden rate and margin rules, and it receives the same handling as those rates.